An inventory assistant for a bike shop can check stock through the shop's own tool and read supplier pages by link. Sometimes a response arrives with a page request in it but no page content, and the developer wonders whether the download failed.

Nothing has failed. The web fetch tool is a server tool, so the Claude API normally fetches content during the request. The exception arises when Claude calls web fetch and a client tool (one that the application runs, such as the stock check) in the same group of parallel tool calls. The API then returns the response with `stop_reason: "tool_use"` before that fetch has run.

To continue, the application runs the stock check and sends back the client `tool_result` blocks. The API performs the pending fetch at that point. The developer should not download the supplier page or write a `tool_result` for it.